**Same Admin API key, same request, but our project tags call only gets a `403` when it runs from CI. Do I need a key with more scope?**

Look at `error.details.error_code` before you touch the key. If it says `ip_not_in_allowed_range`, the Claude Admin API rejected the call because it came from outside your organization's IP allowlist. The remedy is to send the request from an allowed address.

A scope problem looks different in project tags (beta): an Admin API key that lacks the scope a request needs gets a `403` with no error code. Given that your key works elsewhere and only the origin of the request changed, the IP allowlist is the first thing to check.